A VS Code user who wants Claude to look at the errors and warnings now showing in the Problems panel does not need Claude to edit a file first. Since Claude Code 2.1.285 (September 29, 2026), Claude in the extension's panel has been able to read them whenever it needs to. That release delivered the ability as an on-demand diagnostics tool for the VS Code extension.